An engineering director at a software company hears customers asking his product's AI assistant to make slide decks, and he has to decide whether his own team should build that feature.

Box faced the same choice, as Anthropic's Box case study describes. Early customers of the Box Agent, Box's AI agent, consistently asked for the ability to generate presentations, documents and other file formats. Box decided against building this in-house, judging that it did not make sense from a timing, effort or focus standpoint. The in-house path would have meant standing up a distributed code-execution environment across Box's data centers and meeting the 5-nines reliability bar that Box's customers expect. Box's team estimated that work at months of engineering time. Box used Anthropic's Skills API for the file generation instead, relying on Anthropic's pre-built skills for PowerPoint, Excel, Word and PDF.